`debug-model`, the model-auditing slash command in the financial-analysis plugin of Anthropic's anthropics/financial-services repository, covers two cases for finding its input. When a file path is provided, Claude is told to use it. When none is provided, Claude is told to ask the user for the financial model to review. The command's closing instruction states:

```
If a file path is provided, use it. Otherwise ask the user for the model to review.
```